Four items can be pulled from a conversation in which a business owner has already performed a task with Claude: the order of events, each file or system that supplied data, each judgment call, and each moment the owner said "no, actually". These are labelled sequence, sources, decisions and corrections. Because the transcript already holds them, it serves as the specification for the new skill, and a fresh round of questions is ruled out. This instruction comes from "Capturing the Task", the capture guide of the `build-agent` skill in Anthropic's Small Business plugin.